**Q: A check we issued yesterday hasn't cleared the bank. I assume I can leave it alone for now without booking anything?**

That assumption matches the reconciliation skill in Anthropic's finance plugin. An outstanding check is a Category 1 item, a timing difference, and no adjusting entry is needed. The same category includes deposits in transit, in-transit transactions that are posted in one system but pending interface to the other, and transactions awaiting approval to post in one system. The skill expects all of these to clear within the normal processing cycle, typically 1-5 business days. An item that has not cleared within the expected timeframe counts as an aged outstanding item, which falls under Category 3, Requires Investigation.